**Are Claude's image results from Google too?**

I know Google Maps is behind the maps in Claude, so I figured the pictures come from Google as well and fall under the same privacy policy. I'm writing a short explainer for my team and want to get it right.

**Answer:** The pictures come from a different provider. Image search results in Claude are powered by Bing Image Search, and the data sent to Bing is subject to Microsoft's privacy policy. Google's privacy policy covers the data sent to Google for maps and weather content. For your explainer, image search results are enabled by default on Team plans, whereas Enterprise plans keep them off until an Owner or Primary Owner enables them in Organization settings > Capabilities.